**Choosing the Cowork capability for an Enterprise custom role**

For Claude Cowork tasks that should keep running across desktop, web, and mobile, members need them to run on Anthropic's infrastructure and not on their own machine. In a Claude Enterprise custom role, that ability is called Cowork in the cloud. Using chat and Cowork together in the new unified Claude experience comes from Chat and Cowork unified, while access to Claude Cowork itself comes from the capability named Cowork. These remain distinct toggles only until the organization's deprecation date for the separate chat and Cowork experience, where one has been set.